**User profile create requests always add a profile**

A user profile create request on the Claude API makes a new profile each time it runs. Sending a `reference_id` (your own ID for the customer) that an earlier request already used does not change this: you get another profile. For Linked billing, a Claude Platform OAuth beta, run the create call one time for the customer and save the returned profile ID with that customer's record.